Speeding up development without lowering the quality standards essential in financial services was the problem that sent one Indian fintech company looking for an agentic coding solution. The tool had to cover the whole software development lifecycle, starting at solution discovery and design and continuing to implementation and testing. Anthropic's customer story describes this need as the starting point for the engineering team at CRED, which went on to adopt Claude.